Every Friday, a stock-photo agency counts the captioning jobs that it has sent to Claude as Message Batches, which are arrays of requests submitted together. The intern assigned to the script has begun a `while` loop that tracks where each chunk of results left off.

List methods in the Claude API are paginated, meaning that results come in pages, and the Anthropic Python SDK follows the pages automatically. A `for` loop over the list call yields items across all pages and fetches more as needed.

```python
from anthropic import Anthropic

client = Anthropic()

total = 0
for batch in client.messages.batches.list(limit=20):
    total += 1
print(total)
```

The loop continues past the first 20 batches. In async code with an `AsyncAnthropic` client, the equivalent line inside an `async def` function is `async for batch in client.messages.batches.list(limit=20):`.